It is late, the peer table from Claude looks polished, and Aisha, a valuation analyst, is about to forward it to her vice president unread. The neat formatting makes it feel finished.

One step belongs before she sends it: tracing the numbers that matter back to their sources. Her table came from the comps analysis Skill in Claude for Financial Services Skills, the research preview that Claude for Financial Services users reach through a waitlist. For comps, the check resembles reviewing a new analyst's first draft. Aisha picks two or three valuation multiples and follows them back to the underlying fundamentals, then compares the peer selection rationale with the set she would have chosen. Anything that doesn't tie out she points out to Claude, asking for a revision.

The same check applies to all six of these Skills and to work beyond them, before the output leaves her desk.